Delete file, an endpoint of the Claude API's Compliance API, can be called with curl as follows:

```bash
curl https://api.anthropic.com/v1/compliance/apps/chats/files/$CLAUDE_FILE_ID \
    -X DELETE \
    -H 'anthropic-version: 2026-10-21' \
    -H "Authorization: Bearer $ANTHROPIC_COMPLIANCE_API_KEY"
```

The shell variable `$CLAUDE_FILE_ID` supplies the ID of the target file, and `$ANTHROPIC_COMPLIANCE_API_KEY` supplies the key. Running the command deletes that file permanently, with no way to undo it.